**A colleague told me that self-hosted Claude Managed Agents discovers new models by itself. We're on Google Cloud with `inference.provider` set to `vertex`. Can we just wait for it to show up?**

No. Finding a model through the provider's model list applies to the `anthropic` and `bedrock` providers. On `vertex` (Claude Models on Google Cloud, Google managed) and on `foundry` (Microsoft Foundry), you add any model that is newer than your server's release to the `model_id_overrides` setting yourself.

An entry is needed even when there seems to be nothing to translate. If your account uses the Claude API ID for that model, map that ID to itself. Restart your servers once the setting is changed.